**Recipe: one usage request that covers two keys and two workspaces**

*Goal:* a week of daily token usage for a product whose traffic is spread over several API keys and workspaces in a Claude Console organization.

*Tool:* cURL against `/v1/organizations/usage_report/messages`, from the legacy Usage and Cost API. For an integration that doesn't exist yet, prefer the Usage and Cost Analytics API, which is in beta.

*Gather beforehand:*

- An Admin API key, exported as `ANTHROPIC_ADMIN_KEY`. Workspace-scoped keys don't work on this endpoint.
- The API key IDs, in the form `apikey_...`. The List API Keys endpoint returns them for your organization.
- The workspace IDs, in the form `wrkspc_...`. Call List Workspaces, or look them up in the Claude Console.

*Method:* write the time window as two timestamps in the query string, then repeat each bracketed filter once for every ID. Both filters can appear in the same request.

```bash
curl "https://api.anthropic.com/v1/organizations/usage_report/messages?\
starting_at=2025-01-08T00:00:00Z&\
ending_at=2025-01-15T00:00:00Z&\
api_key_ids[]=apikey_01Rj2N8SVvo6BePZj99NhmiT&\
api_key_ids[]=apikey_01ABC123DEF456GHI789JKL&\
workspace_ids[]=wrkspc_01JwQvzr7rXLA5AGx3HKfFUJ&\
workspace_ids[]=wrkspc_01XYZ789ABC123DEF456MNO&\
bucket_width=1d" \
  -H "anthropic-version: 2026-10-21" \
  -H "x-api-key: $ANTHROPIC_ADMIN_KEY"
```

*What each part does:* `starting_at` and `ending_at` span January 8 to January 15, and `bucket_width=1d` aggregates that span into daily intervals. The `anthropic-version` header is set to `2026-10-21`, and `x-api-key` authenticates the call.

*Variation:* a third key needs only one more `api_key_ids[]=` line carrying its ID.

*Platform exception:* on Claude Models on Google Cloud (Anthropic managed), the usage endpoint is called through the organization-level base URL with Google Cloud credentials in place of an Admin API key.